Four weeks is the dividing line for how a bar or law school exam plan gets built in Anthropic's claude-for-legal repository. Counting from the current date, an exam under 4 weeks out calls for cram mode, while one at least 4 weeks out gets normal mode. This weeks-to-exam calculation belongs to the schedule-building step of the Law Student plugin's study-plan skill.